There is no need to open the Claude Console or claude.ai to diagnose a scope mismatch on the Claude Compliance API, because the error message reports both sides. It shows what the key carries after `Got:`. It then shows what the endpoint wants: a read endpoint offers alternatives after `Needed one of:`, while a delete endpoint states its required scope after `Needed:`. This message arrives when the `x-api-key` value is valid but lacks an accepted scope, and the response is 403 Forbidden with `error.type` `permission_error`.